**Question:** I'm on the Free plan. Can I still submit my connector to Claude's directory?

**Answer:** Not from a Free account. Submitting to Anthropic's directory, the catalog of plugins and connectors at claude.ai/directory, requires a claude.ai account on a Pro, Max, Ultra, Team, or Enterprise plan. The requirement is the same for both kinds of listing, an MCP connector and a plugin bundle. Before choosing a plan, note that the listing belongs to the organization you submit from. On Pro, Max, and Ultra you submit from your own account, while Team and Enterprise also have a role requirement: an Owner can submit, and on Enterprise so can a member who was granted the **Directory** permission.